Staring at a terminal while a commit-message helper keeps trying a doomed call is annoying, and the author of one such Go command-line tool wants it to report trouble after a single attempt so the user can decide what to do.

The delay comes from the Anthropic Go SDK's automatic retries. Unless told otherwise, the client repeats a request up to two more times when it meets a retryable error, such as a 429 or 5xx response from the Claude API. One original attempt plus two retries makes three. The `option.WithMaxRetries(n)` option sets a different number, and zero disables retrying:

```go
client := anthropic.NewClient(
	option.WithMaxRetries(0), // default is 2
)
```

Passing a larger number has the opposite effect and allows more attempts before the error reaches the tool's code.